**Restarting a refused turn elsewhere with no token earns no credit**

Suppose Claude refuses a request and the refusal includes no token, so the application starts the turn over on a different model. That new attempt receives no fallback credit. With Resumable Messages, a beta on the Claude API (`resumption-2026-10-08`), the credit depends on the resumption token, which a refusal returns in `stop_details.resumption` when the type is `available_on_other_model`.